`backend.drain_changes()` (TypeScript: `backend.drainChanges()`) supplies the `state_changes` half of the state report in Anthropic's example driver for Claude's beta browser toolset, and `backend.tabs()` supplies the `tabs` half. `backend` is your own wrapper around a browser automation library. Every custom driver needs this report of all open tabs and of what changed since the last one. TypeScript passes it to the base constructor as `browserState`:

```typescript
browserState: () => ({
  tabs: backend.tabs().map((tab) => ({
    tab_id: tab.id,
    title: tab.title,
    url: tab.url,
    active: tab.id === backend.active
  })),
  state_changes: backend.drainChanges()
})
```

Python defines a `_browser_state` method instead.